The April 2026 redesign of the Claude Code desktop app rested on Anthropic's view that, for many developers, the shape of agentic work has changed. Instead of typing one prompt and waiting, a developer might start a refactor in one repo, a bug fix in another and a test-writing pass in a third. Anthropic described the developer's role as that of an orchestrator, who checks on each task as results come in, steers when something drifts and reviews diffs before shipping.